tiktok-ads-conversion-qa is a diagnostic skill in TikTok Ads Optimizer - Automations.app, a plugin listed in the Claude marketplace on claude.com. It diagnoses browser/server conversion events, deduplication and attribution, along with discrepancies between Pixel and Events API. The skill is one of 11 read-only agent skills that the plugin includes for TikTok Ads work.